**Detecting Claude thinking blocks in PHP: class check or type string? We run PHPStan.**

Both checks identify a thinking block, the part of a Claude API response that holds the model's reasoning. In the Anthropic PHP SDK you can write `$block instanceof ThinkingBlock` or `$block->type === 'thinking'`. Since you use PHPStan, choose `instanceof`: it narrows the type, so the static analyzer treats `$block` as a `ThinkingBlock` inside the branch. The string comparison is also a valid way to detect the block.

```php
use Anthropic\Messages\ThinkingBlock;

foreach ($message->content as $block) {
    if ($block instanceof ThinkingBlock) {
        echo $block->thinking;
    }
}
```